**When a Claude Code background session edits in place without git**

A background session working in a directory that is not a git repository can end up changing files in place even though `worktree.bgIsolation` is still `"worktree"`, the default that normally holds back `Edit` and `Write` until `EnterWorktree` is called. Claude Code lifts that restriction in this case once a particular hook has failed: the `WorktreeCreate` hook. The release applies outside a git repository.